# Design note: control boundaries for Claude for Microsoft 365

This note lists what an organization does and doesn't control when it manages the Claude add-in for Excel, PowerPoint, Word, and Outlook from the Enterprise Admin Console.

**The console delivers configuration.** Once a member signs in with their Claude account, the add-in takes its connection and settings from the console, while prompts go to the gateway or cloud provider. Members can change the connection, and the settings cover only members signed in to this organization. Access control belongs at the gateway or provider.

**The sign-in switch doesn't limit which account is used.** On or off, "Log in" accepts another paid Claude account or organization. With a personal plan, for instance, prompts and document content go to Anthropic and console settings have no effect.

**The redirect URI exposes tokens.** Microsoft sign-in, which connects the add-in to Foundry or a gateway using the Office work account, requires a Single-page application platform with `brk-multihub://pivot.claude.ai` in the Entra app registration. Two parties can request tokens from an app that has it:

- *Another Claude organization that a member authorizes.* It can ask for the member's ID tokens, and for access tokens to Azure AI or other APIs the app has consent for, then send them to its own address. Tenant restrictions, which block organizations you don't allow, limit this only for traffic through your proxy.
- *A sideloaded manifest.* Restrict sideloading before adding the URI. For Excel, PowerPoint, and Word, turn off Office Store access after deploying the add-in, then check that members still see it. For Outlook, remove the My Custom Apps role. These settings limit sideloading but may not block every way to do it.